**`models.settings`, `compaction.triggers` and `pricing.models` are file only**

These three settings of a self-hosted Claude Managed Agents server share two traits: each is keyed by model ID, and none has an environment variable. They are written in the server's YAML settings file, which is `compose.config.yaml` on Docker Compose and the `server.config` value of the server Helm chart on Kubernetes. `models.settings` changes the built-in model catalog, `compaction.triggers` sets the context size at which a turn compacts its history, and `pricing.models` sets token prices.